**The action-creator skill**

`action-creator` is a skill in the Email Agent Demo, part of Anthropic's claude-agent-sdk-demos repository on GitHub. Its file is `email-agent/agent/.claude/skills/action-creator/SKILL.md`. The skill creates action templates, which are TypeScript files that define reusable, user-specific email operations. A user runs one of these operations with a single click in the demo's chat interface. The skill's description gives three sample workflows: sending a payment reminder to ACME Corp, forwarding bugs to engineering, and archiving old newsletters from specific sources.